**`EnvironmentWorker` and the poller: SDK availability**

`EnvironmentWorker` and the poller are the SDK worker helpers for self-hosted Claude Managed Agents (beta) environments, used to claim work and run tools on your infrastructure. They exist only in the Python, TypeScript and Go SDKs, and are absent from Java, Ruby, PHP, C# and Rust. Run the worker with one of those three SDKs or the `ant` CLI. The exception is Claude Models on Google Cloud (Anthropic managed), where none of these pre-built workers is supported. The Python import is:

```python
from anthropic.lib.environments import EnvironmentWorker
```